When a Claude Tag token fails at a token endpoint that handles agents from Claude Managed Agents, the result is expected, since the two products don't share a token format. Claude Tag has its own guide, "Connect an authorization server," among its federated-access pages. The checks that the token failed were designed for workload authorization grants, the beta agent-identity JWTs (available by request) whose format derives from the Workload Authorization Grant draft specification.